An apiary-management app logs hive inspections through an agent with long-term notes. A supervisor process killed the job runner overnight, and this morning the restarted runner refuses new work with `something already exists at the memory store's path`.

The runner is a Claude Managed Agents (beta) self-hosted worker, the SDK's `EnvironmentWorker`, which downloads each attached memory store to `/mnt/memory/<store-name>/` and syncs it on an interval. A killed worker can leave that directory behind, and the leftover blocks the next mount.

Removing the directory named in the log clears the error, at a cost: any unsynced edits inside it are lost. If a session went `idle` with `requires_action` because of the failed mount, sending `user.interrupt` after the cleanup re-queues the work. Stopping a sandbox with a signal that the entrypoint turns into cancellation, not a kill, lets the final upload run.